**How to check a Claude Managed Agents agent against Anthropic's security guide**

Anthropic has published a security guide, and an agent built on Claude Managed Agents has settings, its configuration, that can be measured against that guide. Claude Code has a command that makes the comparison.

1. Choose the moment. The check is meant for the period before the agent goes to production, so run it while the configuration is still being prepared for launch.

2. Open Claude Code and run the command:

```
/claude-api managed-agents-secure
```

3. Let the command do the comparison. It takes the Managed Agents agent's settings and compares them with Anthropic's published security guide. This replaces the manual job of reading the guide line by line and holding each line up against your configuration.

4. Read the report. The output in the Claude Code terminal lists the settings to change, which gives you the specific items in the agent's configuration that need attention before launch.

The whole check takes one command. What you get back is a list of the agent's settings to change, drawn from the comparison between your configuration and the guide.